**I figured Docker's default stop behavior was generous enough for our Managed Agents self-hosted workers. Do I really have to change it?**

Yes. Docker follows the stop signal with SIGKILL after 10 seconds by default. A Claude Managed Agents (beta) self-hosted worker needs time to end an in-flight tool call and to upload changed files to a memory store, so stop it with SIGTERM and extend the wait before any hard kill.

On `docker run`, pass `--stop-timeout 60`. For a Python worker, pass `--stop-timeout 210`. Under an orchestrator, set the termination grace period to the same number of seconds: 60, or 210 for Python.